A university IT developer is planning how to label Claude projects by department, course, grant and term. The course catalog alone has thousands of entries, and he needs to know whether the scheme will fit before he builds the sync job.

Project tags, a beta feature of the Claude Admin API (header `ce-project-tags-2026-10-09`), have four limits. A tag key is the label's name, and a tag is that key's value on a project.

| What | Limit |
| --- | --- |
| Active tag keys in an organization | 64 |
| Tags on a project after a request | 16 |
| Tag keys in one request to set tags | 64 |
| Active values on a tag key's list | 250,000 |

Tags whose tag key is archived still count toward the 16, and removals count toward the 64 keys per request. One key per course would exceed 64 keys, while a single course key with thousands of values fits.